**Q:** I add Skills through the Claude Console rather than by calling an endpoint, so I figured Claude Enterprise's Skill scanning catches them. Correct?

**A:** It doesn't catch them. Skill content scanning, the automated security check for custom Skills in claude.ai and Claude Cowork, doesn't cover the Claude API. Skills uploaded through the Skills API (`/v1/skills`) aren't scanned, and that includes uploads from the Claude Console. For API deployments, rely on the manual review checklist and version pinning. Scanning also doesn't apply to organizations with certain data handling configurations, such as customer-managed encryption keys (CMEK), zero data retention (ZDR), or HIPAA readiness.